Someone who wants to ask Claude about their mobile apps and games, without anything being altered in the process, can use a read-only plugin from the Claude marketplace. Its listing names four things that are never changed: campaigns, budgets, apps and store listings. The plugin that makes this commitment is Seametric Mobile Analytics.